**Finding the first agent turn in a session trace**

Where the first turn of a Claude Managed Agents session appears in an OpenTelemetry trace depends on which request set it off, because the Claude API hangs every turn beneath its triggering request. A session opened empty and then messaged shows the turn under the first `sessions.events.send`. A session whose create call included `initial_events` shows it under `anthropic.sessions.create`. In both cases the span to look for is `anthropic.session.turn`. It arrives only after you register a destination in the Console for the Claude API, and as a beta feature its naming may change.